To tidy stored chats, the developer of a real estate research assistant wrote a cleanup step that shortens long strings and drops blocks it can't read. His history includes guidance from a stronger model, some of it an unreadable blob. That guidance comes from the advisor tool in the Claude Messages API (beta header `advisor-tool-2026-03-01`), and the cleanup has to leave it alone. Both variants, the plaintext `advisor_result` and the encrypted `advisor_redacted_result`, go back unchanged in later requests.

```json
{
  "type": "advisor_tool_result",
  "tool_use_id": "srvtoolu_abc123",
  "content": {"type": "advisor_redacted_result", "encrypted_content": "EqQBCkYIBRgCIiQ5..."}
}
```

A block like this one, shortened here for display, is what `claude-opus-5-6` returns as advisor. His code doesn't need to decode it, because the server decrypts the advice for the executor, the model doing the research. He should pass back the full assistant content with these blocks verbatim.